Which platforms could give a developer one million tokens of context in August 2025 depended on the date. From August 12, 2025, the Claude API and Amazon Bedrock offered it in beta for Claude Sonnet 4. Vertex AI joined them on August 26, 2025. The feature behind both dates is the 1M token context window.